**In Claude Code, if an allow rule matches a command and my hook rejects it, who wins?**

The hook wins. A blocking hook takes precedence over allow rules in Claude Code. When a PreToolUse hook, a shell command that runs before the permission prompt, exits with code 2, the tool call stops before permission rules are even evaluated. An allow rule that would otherwise have let the call proceed makes no difference.

The reverse doesn't hold, since a hook returning `"allow"` can't override a deny or ask rule. One caveat involves mods: with no managed settings, no `managed-mcp.json` file, and no Team or Enterprise `/login` as the session's credential, an installed `tool.check` mod can approve a call that your hook blocked.